Sergio supports a sales team on the Claude for M365 add-ins, deployed through an LLM gateway. He's happy for reps to let Claude edit decks freely, but several clicked the most permissive option on an approval prompt just to clear it, and he wants that shortcut removed.

That option is the "Dangerously always allow" button on approval cards, which switches a user to the mode shown as "Skip all permissions". The slug `permission_mode.dangerously_always_allow`, listed in the `disabled_features` configuration key, removes the button. Users already in that mode are moved to "Accept all edits".

```text
disabled_features=permission_mode.dangerously_always_allow
```

This manifest parameter applies org-wide. A stricter slug, `permission_mode.accept_all_edits`, keeps users in "Ask before edits", which is more than Sergio needs. Neither slug removes a connector's own "Always allow" button from its approval card.